MagicSchool, a K-12 AI platform, relied on off-the-shelf third-party systems to help flag student messages before it built its Claude-powered moderation layer. Keanon O'Keefe of MagicSchool said that as the company grew and reviewed more message threads, it saw that context was not always handled appropriately. The systems could not specialize to MagicSchool's educational use cases, and the company found itself fighting false positives (unwarranted flags) and false negatives (missed concerns) across various categories.